Every Monday, the office manager of a veterinary group emails Claude invitations to whoever started that week. She would rather new staff find the company's Claude Team organization themselves when signing up with their work address.

Organization discovery does this for Team and Enterprise organizations that don't use single sign-on (SSO). To switch it on:

1. Log in to Claude as an Admin, Owner or Primary Owner.
2. Open Organization settings > Organization and access. The organization's domains appear at the top of the page.
3. Next to the domain that staff should search for, click the toggle under Discoverable.
4. Under User provisioning, find New member approval and pick "Approve automatically" or "Require admin approval."

The last choice determines whether people are added as soon as they ask or wait until an admin reviews their request.